Channel sharing across Slack Enterprise Grid workspaces has an effect on Claude Tag Bundles, the named sets of access such as connectors and repositories. Once a channel is shared with another workspace, the Bundles that apply in it change. This is one of the gaps in an audit through the Claude Tag API, which is in beta for Claude Enterprise organizations only, so an access report shouldn't treat a shared channel like an unshared one.